Intuit QuickBooks is a plugin listed in the Claude marketplace, at claude.com/marketplace/plugins/quickbooks-labs. Its listing describes it as a way to do QuickBooks Online bookkeeping in Claude. The tasks it names include categorizing transactions, reconciling accounts, running financial reports, sending invoices and recording bills, all from a conversation with Claude.